A developer at a tutoring startup has been writing her own loop that asks a model for code, runs it in a container, and feeds the result back. She wants the platform to run that loop instead.

Claude Managed Agents (beta) does this: Claude picks tools, they run in a sandbox, and updates stream back. A first run takes four steps, each with its own place in the Python SDK:

1. Create an agent, which defines the model, system prompt and tools, with `client.beta.agents.create`.
2. Create an environment, which defines the sandbox, with `client.beta.environments.create`.
3. Start a session, a running agent instance that references both, with `client.beta.sessions.create`.
4. Send a message and stream the response with `client.beta.sessions.events.stream` and `client.beta.sessions.events.send`.

The agent and environment come first because the session needs their IDs. Here `client` is an `Anthropic()` instance from the `anthropic` package.